Resuming a saved chat days later raises a routing question for any service that calls Claude from more than one account: which account should carry the request? With Claude Haiku 5.5, pick the one under which the chat was generated. An unlinked account gets a successful response, yet the thinking blocks holding the earlier reasoning are removed before the model reads the input. Replaying through the producing account is one of the migration steps for Claude Haiku 5.5, and it matters most to designs such as one store serving many customers.